**Briefing: Spellbook and Claude**

*What the company does.* Spellbook is a legal AI company whose Claude-powered agents draft and review contracts inside Microsoft Word and compare their terms against the market. Often, before a lawyer opens a contract, the AI has already pulled it in from email, Slack, or Salesforce, flagged the risks, and drafted the redlines (the marked-up proposed edits).

*Who uses it.* Anthropic's case study of Spellbook reports that the company has grown to 5,000 customers across 80 countries since launching in 2022. They range from law firms to in-house legal teams at companies like LG, Dropbox, and eBay.

*What lawyers see.* One visible part of the product is a Word add-in, which CEO and co-founder Scott Stevenson describes as "kind of like Claude Code, but for contracts." Its agents spot issues, negotiate terms, and revise agreements directly in the document, so lawyers keep their file format, formatting, and habits. Around the add-in sit a drafting tool that retrieves language the team has used before and a chat that answers questions with citations a lawyer can check.

*Reported results.* The case study gives these figures:

- The Claude-powered review agents run across about 530,000 contracts every month.
- Practicing lawyers send the product more than 700,000 chat messages each month.
- The time to complete an agreement fell 10x, from roughly 10 hours of lawyer work to about one.

The last figure has a cost side. Before large language models, one agreement could absorb 10 hours of a lawyer's time, which made it a $10,000 document at a top firm where a partner bills $1,000 an hour.